**Q: UK law? Or a comparison of ten states? Does CoCounsel Legal's deep research cover those?**

Both fall outside the `cocounsel-legal:deep-research` skill. Foreign or non-U.S. law is on its list of requests not to handle, and Claude is told to suggest a country-specific version of Westlaw, such as Westlaw UK or Westlaw Canada, or the use of Westlaw International. A ten-state comparison exceeds the skill's limit, because comparisons across more than three jurisdictions are also excluded. For those, the suggested alternative is AI Jurisdictional Surveys on Westlaw.